# Setup review: refusals a team saw in Claude Code

A team's repository setup script contains these lines, and several developers have reported refused file operations in Claude Code.

```bash
ln -s AGENTS.md CLAUDE.md
ln -s ../shared/mcp.json .mcp.json
ln -s ../shared/claude .claude
```

**Lines 1 and 2.** Claude Code will not write to a location that is itself a symbolic link. Editing `CLAUDE.md` returns `it is a symbolic link. Write to the link's target path instead`, which points Claude to `AGENTS.md`. Writing `.mcp.json` returns `Refusing to write through symlink: <path>. Resolve the symlink and pass the real target path explicitly.`

**Line 3.** A write to a file held in the linked `.claude/` directory fails with `Refusing to write into symlinked directory: <path>`.

**Searches in `../shared`.** That folder is outside the working directory. Where Claude Code finds ripgrep only by name and cannot resolve `rg` to an absolute path, it refuses such searches because your `Read` deny rules would not cover them. Install ripgrep through a package manager so `rg` resolves to an absolute path on `PATH`, or search only under the working directory.

**Other search reports.** If a `Read` deny rule names a path through one of these links and the link changes during preparation, the refusal is `a path one of its Read deny rules is written through changed while the search was being prepared. Retry.` A refusal reading `it could not be opened (EACCES)` means the search root exists but would not open, and the parenthesized code is the operating system error.

**Not caused by the script.** `its permission check expired before it ran (too many concurrent file operations). Retry.` comes from an approval record evicted under load, and retrying checks permissions afresh. Refusals on every file in a Windows AppContainer or restricted-token sandbox call for v2.1.265 or later. macOS read refusals for files nothing rewrites, like a dragged-in screenshot, call for v2.1.273 or later.